# Deciding whether to take AI Fluency for Scientists (beta)

AI Fluency for Scientists is a beta course on Claude Academy, a structured program that teaches researchers to approach their work in an AI-fluent way. The points below help decide whether it suits you.

**It fits if you are a working life scientist.** The intended audience is bench, computational and clinical scientists. Previous experience with AI is not required.

**It fits if your time comes in small pieces.** The 40 lessons add up to about 3 hours, and a single lesson runs from 2 to 7 minutes. Most of them are hands-on exercises that you do in Claude.

**It fits if you want to leave with working tools.** Learners build three things:

1. A workspace in which Claude already knows your research, so that you no longer have to explain it.
2. An agent that finds new papers in your field and sends you a report every week.
3. A benchmark of five tasks that shows whether a new model does your work better.

**It fits if you keep wondering whether a new model release matters to you.** The course argues that models arrive often and that their public scores reveal little about any one scientist's work. The benchmark you build is a repeatable measurement on tasks you care about, and it gives you an answer within minutes when a model comes out. You also decide ahead of time what you will do once AI improves at those tasks.

**It does not fit if you need a badge.** AI Fluency for Scientists awards no completion badge.